A tax-season bookkeeping assistant keeps a table of reasoning allowances: a small token count for easy questions, a large one for hard ones. It was tuned on an earlier Claude model using extended thinking, the manual mode that sets `thinking.type` to "enabled" and supplies `budget_tokens`. The team now plans a move to Claude Sonnet 5.6.

That table can't come along. Extended thinking is deprecated on Claude Opus 4.6 and Claude Sonnet 4.6, and later models do not accept it.

Adaptive thinking takes its place: the model judges how much to think, and the effort parameter steers that judgment. It is always on for Claude Sonnet 5.6, Claude Opus 5.6 and Claude Fable 5.2. Claude Haiku 5.5 supports adaptive thinking too. The migration removes `budget_tokens` from requests and uses an effort level to influence the amount of thinking.